Anthropic's guide "Using LLMs to secure source code" recommends a variant search once a vulnerability's root cause is fixed. The model looks at two levels. The first is the same pattern: other call sites or copies of the same buggy code elsewhere. The second is the same class, since a codebase with one SQL injection vulnerability tends to have more of them. To close the loop, the validated findings and patches are used to update the threat model, which defines what counts as a vulnerability in the system.